**Q: I want Claude Cowork to write my on-call handoff. Which integrations should I connect, and what does each one contribute?**

Three connectors are useful for this in Claude Cowork, and you set them up under Customize → Connectors:

- **PagerDuty** pulls every page from your shift, along with the ack time, the resolution and the alert that fired.
- **Slack** reads the incident channels and `#support-escalations`, which shows what customer support raised during the week.
- **GitHub** lists every production deploy that shipped during your shift, with its change summary.

GitHub is the optional one of the three. Connect it when you want Cowork to pull the deploy list for the brief alongside the pages and escalations.